**Auditing who can use a member's own plugin**

To learn whom a Claude Enterprise member has given access to their personal plugin, you can query the Plugins API, though you cannot edit the result there. Only the owner grants access, in claude.ai, to all members, to a group, or to named people. Read the output with care: an entry remains visible even when the organization has disabled that kind of sharing, in which case it gives nobody access, and nothing in the listing says so. These grants are called shares, returned by `GET /v1/organizations/plugins/{plugin_id}/shares`.